**Stopping shell allow rules from bypassing auto mode's review**

In Claude Code's auto mode, a shell command can avoid the classifier by matching a Bash or PowerShell rule in `permissions.allow`. To suspend those rules for the commands Claude runs while the classifier is reviewing them, put this in user or managed settings:

```json
{
  "autoMode": {
    "classifyAllShell": true
  }
}
```

The Boolean is known as `autoMode.classifyAllShell`. Claude Code v2.1.193 is the earliest version that supports it, and Code Mode sessions handle it differently.